After a week of debate, graduate student Wen has picked Kyoto from the destinations that Claude compared for her. She now faces seven empty days on a calendar and no idea what to see, where to eat or what to reserve.

She can stay in the same Claude app conversation, because once a destination is chosen, Claude can research and build a day-by-day itinerary. Wen can ask it to include sights, neighborhoods, restaurants, day trips, approximate costs and booking information. Her follow-up prompt reads: "I've decided on Kyoto! Can you create a 7-day itinerary with specific recommendations for temples to visit, neighborhoods to explore, restaurants for each meal, and day-trip options? Include approximate costs and booking information." The prompt gives the trip length and lists each kind of recommendation that she wants in the plan.